Marek runs IT for a small logistics firm and is writing a service that hands each employee their own Claude Desktop settings. He wonders what URL path the service must live at and what the app will send. The feature he is building is a bootstrap server, an HTTPS endpoint that returns a user's configuration as JSON. Claude Desktop fetches it with a `GET` to whatever address is in `bootstrapUrl`, so no particular path is required:

```http
GET /user/bootstrap HTTP/1.1
Host: YOUR_BOOTSTRAP_HOST
Authorization: Bearer eyJhbGciOiJSUzI1NiIs...
If-None-Match: "abc123"
```

The `If-None-Match` header appears only when the app holds a cached response. If Marek instead uses request-headers mode, where `bootstrapHeaders` or `bootstrapHeadersHelper` supplies credentials without a per-user sign-in, the `Authorization` line is whatever those configured headers provide.